On Monday, a contractor inherits a garden-planning assistant built on Claude. The handover note says to ship the fourth prompt revision because it is faster, but the timing figures were only ever pasted into a chat session that she cannot open.

The `/claude-api hillclimb` workflow, which improves an app in rounds against a fixed eval, rules out that gap. Any metric that influences which variant (a round's version of the app) gets picked must already appear in three places when the pick is made: the result rows, the status table and the report. The standard is that the flow directory, `.claude/hillclimb/<flow>/`, is enough on its own. With `report.html`, `narrative.md` and the `vN/` files, she should be able to check every number behind the recommendation, speed included, with no chat history.